"Named export 'SeverityNumber' not found" is the TypeScript error raised on importing `@opentelemetry/exporter-trace-otlp-http` when package versions conflict. From 0.300.0, the exporter needs a newer `@opentelemetry/api` than `@opentelemetry/sdk-trace-node` allows. For Anthropic SDK tracing, one fix keeps `@opentelemetry/sdk-trace-node` and installs an earlier exporter:

```bash
npm install @opentelemetry/exporter-trace-otlp-http@"<0.300"
```

The other fix allows the latest exporter. Replace `@opentelemetry/sdk-trace-node` with the packages below, then set up your tracer provider the way Anthropic SDK tracing setup does, registered before the first call that you want to trace:

```bash
npm install @opentelemetry/api @opentelemetry/sdk-trace @opentelemetry/context-async-hooks @opentelemetry/core
```